**Q: Since I started using `claude --worktree`, my main checkout lists worktree contents as untracked files. How do I make that go away?**

Add the worktree folder to your `.gitignore`:

```text
.claude/worktrees/
```

When you start Claude Code with `--worktree`, it creates a git worktree (a separate working directory with its own files and branch) under `.claude/worktrees/<name>/` at your repository root by default. That location sits inside the repository, which is why its contents can show up as untracked in the main checkout. With `.claude/worktrees/` listed in `.gitignore`, the worktree contents no longer appear there as untracked files.